**How many things should one outreach email ask for, according to the outreach-composer skill?**

Exactly one, and it should be small. The Slop Test in the outreach-composer skill of Anthropic's small-business plugin applies that rule to every message and contrasts two versions:

```
Bad:  Let me know if you'd like to explore how we might be able to help
      with your facilities needs.

Good: Worth a 10-minute call Thursday?
```

The file's reasoning is that a vague ask earns a vague non-response. A specific small ask gets either a yes or a no, and it counts both answers as useful.